The `--base-url` flag sets the API host for the Claude Platform `ant` CLI, and the environment variable `ANTHROPIC_BASE_URL` serves the same purpose. In the latest version of `ant`, a request that passes `--profile` with no key or token piped in ignores the variable and resolves the host in this order:

1. `--base-url`, if passed
2. the profile's `base_url`
3. `https://api.anthropic.com`, if the profile has no `base_url`